Reading one particular version of a Managed Agents agent on Amazon Bedrock, instead of the latest, takes a number no lower than 1. In the Anthropic Terraform provider, that number goes in the optional `version` argument of the `anthropic_beta_bedrock_agent` data source. Leave the argument out and the lookup gives you the agent's most recent version.

```hcl
data "anthropic_beta_bedrock_agent" "pinned" {
  agent_id = "<agent ID>"
  version  = 2
}
```